Knowing who makes decisions at an agency is one need of a company selling to US state and local government. From inside Claude, such a company can look up an agency's decision-maker contacts by name and job title. On the free plan these lookups are limited. The Claude marketplace listing that provides this contact search is Civic IQ, which requires its own account.